**Q: How do I give a Claude Agent SDK agent tools that live on an outside server?**

Configure the servers with `mcpServers` if you write TypeScript, or `mcp_servers` if you write Python. This option defines external tool servers, and it is how you connect the agent to external tools with MCP, the open standard those servers use.

Like the SDK's other feature settings, it is a field of the options object you pass when starting the session. In TypeScript that object is `Options`, and in Python it is `ClaudeAgentOptions`. The field is optional. Defining servers is a different job from approving tool calls: pre-approval is set through `allowedTools` / `allowed_tools`, and a custom approval callback goes in `canUseTool` / `can_use_tool`.